**Worked example: estimating Claude prompt cache hit rate from request timestamps**

A service calls the Claude API and records when each request was sent, but it does not log token usage. Its cache hit rate can still be estimated by simulating the TTL walk. The TTL (time to live) is how long a prompt cache entry survives. Reading an entry refreshes it, so each request only needs comparing with the one immediately before it.

The procedure is to sort the timestamps and count a hit whenever the gap to the previous request is less than or equal to the TTL.

```python
def simulated_hits(timestamps, ttl):
    ts = sorted(timestamps)
    return sum(1 for prev, cur in zip(ts, ts[1:]) if cur - prev <= ttl)
```

Take six requests at 0, 10, 20, 500, 510 and 2000 seconds. The gaps are 10, 10, 480, 10 and 1490. The following TTLs are arbitrary values for the arithmetic, not platform settings. A TTL of 100 seconds yields three hits, and a TTL of 600 seconds yields four.

For a real analysis, run the walk once for each cache TTL that the platform offers. The difference between the durations is the ceiling of the longer-TTL lever on that application's real traffic. In the toy data the longer duration gains one hit in six requests.

The same data shows why comparing the average gap to the TTL misleads. The mean gap is 400 seconds, which exceeds 100 seconds and suggests that the shorter TTL never hits. The walk found three hits, because the requests arrive in bursts and an average ignores burstiness.